**`BetaJSONOutputFormat` (Claude Platform, beta Messages API)**

`BetaJSONOutputFormat` is an object type in the beta Messages API of the Claude Platform. It has two fields. The `type` field takes the literal value `"json_schema"`. The `schema` field is typed `map[unknown]`, a map whose values have no fixed type, and it holds the JSON schema of the format.

```
BetaJSONOutputFormat object
  type: "json_schema"
  schema: map[unknown]
```